Lighting cues, rehearsal notes and prop lists for a touring theater company all sit behind one Model Context Protocol (MCP) server on the company's private network. The company's only developer wonders whether reaching that server is something Claude can do just from code, just from claude.ai, or from either.

Both routes exist. MCP tunnels let Claude use MCP servers inside a private network, and they work with two products. Claude Platform covers apps and agents built with the Messages API or Claude Managed Agents; there, MCP tunnels are in research preview and access has to be requested. Claude Enterprise covers an organization's members who work in claude.ai; there, MCP tunnels are available, and the Anthropic account team handles access.

The developer picks the product where the server will be used. Using it in both means getting access and setting up a tunnel for each.